Bram manages IT for a support center and wants a Claude Desktop sign-in to the company's LLM gateway to last one eight-hour shift. He set `inferenceSessionLifetimeSec` to `28800`, yet agents remain signed in the next morning.

That key doesn't end sessions. Claude Desktop uses `inferenceSessionLifetimeSec` only to time a re-authenticate banner, and it doesn't sign users out when the time runs out.

The real limit for gateway single sign-on is set at the identity provider. Bram needs a limit there that applies to refresh tokens and counts from when the user signs in. He sets it to eight hours and keeps `inferenceSessionLifetimeSec` at the same length in seconds, `28800`, so agents see the banner before they reach the limit. When a session expires under the provider's policy, Claude Desktop shows a **Sign in again** prompt that reopens the sign-in page in the browser.